At a regional food bank, the finance manager wants Claude's help with a reply to the auditor, and the HR lead wants help screening applicants. Neither task involves clients, so both assume no permission is needed. The example AI use policy in Claude Academy's nonprofit tutorial says otherwise. Its ask-first tier, for legitimate but higher-stakes work that goes to the policy owner before it begins, lists these items alongside client-identifying information:

- Bulk donor exports, wealth screening or major-gift research on named individuals.
- HR and personnel matters: hiring screens, performance write-ups and investigations.
- Using a connector to link Claude to a new system of record, such as a CRM, case management or finance system.
- Preparing filings or formal responses to a regulator, auditor or attorney.

Both managers bring their plans to the policy owner, who agrees on guardrails with them and records the decision.